A legacy code migration tool converts large files with `claude-opus-5-6` and picks up wherever the output pauses. One night its loop crashes: the response stopped early, and the token the code expected was missing.

The tool uses Resumable Messages, a beta feature of the Claude Messages API (beta header `resumption-2026-10-08`) that resumes a paused turn with a token. A turn can stop with no token, and such a turn can still be continued.

The fix begins with checking that `stop_details.resumption` has the type `available` before reading the token. Without an `available` token, the code looks at `stop_reason`. A value such as `end_turn` means the turn ended. With `max_tokens`, `server_timeout` or `pause_turn`, the resumption field has another type, such as `unavailable`. That case, and `model_context_window_exceeded`, lead to the Resumable Messages troubleshooting guidance, which explains how to continue a turn that has no token and how to fix a request that fails.